**Reply to a colleague: "Does our AWS account get us Claude, and which parts?"**

Hi Marek,

You asked about two projects, the ticket tagger and the new batch-and-agent system. Anthropic announced two AWS offerings in spring 2026, and their names look alike, so I will take them in turn.

**Claude in Amazon Bedrock** opened to every Amazon Bedrock customer on April 16, 2026. It served the Messages API at the endpoint `/anthropic/v1/messages`. On that date, Claude Opus 4.7 and Claude Haiku 4.5 could be reached self-serve from the Bedrock console, across 27 AWS regions, with global endpoints as well as regional ones.

**Claude Platform on AWS** followed on May 11, 2026. It brought the Claude API to Anthropic-managed infrastructure that you reach through AWS, with AWS billing and IAM authentication. The launch listed these capabilities through native AWS endpoints:

- the full Messages API
- the Files API
- the Message Batches API
- Claude Managed Agents
- Agent Skills
- code execution
- tool use

For the ticket tagger, the model matters before the route. The code still names `claude-3-haiku-20240307`, which is Claude Haiku 3. Anthropic retired that model on April 20, 2026, and from then on all requests to it returned an error. The recommended upgrade was Claude Haiku 4.5, one of the two self-serve models in the April 16 Bedrock opening.

For the new system, you said that you want overnight batches and Claude Managed Agents, Anthropic's fully managed harness for running Claude as an autonomous agent, which launched in beta on April 8, 2026. Both the Message Batches API and Claude Managed Agents were on the Claude Platform on AWS launch list, so I would start the evaluation there.

Best,
Ilse